**Abstract definitions aren't helping my junior reviewers. Got a concrete failure for each Agent Skill evaluation dimension?**

Here is one for each of the five:

- **Triggering accuracy:** the Skill fires on every mention of a spreadsheet, even when the user only wants to discuss data.
- **Isolation behavior:** the Skill references files that don't exist in its directory.
- **Coexistence:** a new Skill's description is so broad that it steals triggers from existing Skills.
- **Instruction following:** Claude skips validation steps or uses the wrong libraries.
- **Output quality:** generated reports have formatting errors or missing data.

Point out that the first and third both involve activation. Triggering accuracy concerns whether the Skill itself activates for the right queries, while coexistence concerns whether adding it degrades other Skills.